The "Only on your computer" option in Settings > General was removed from Pro, Max, and Ultra plans on October 6, 2026. From that date, new Claude Cowork tasks on those plans ran in the cloud on every surface, with no setting left for choosing where a task runs. Users who were still set to run Cowork only on their computer were moved to the cloud the next time they opened the desktop app. They saw a notice, had nothing to set up, and could not switch back.